**Where transcript text should live over many rounds**

If the session steering an eval improvement loop read traces itself, transcript content would build up in its context with every round. To avoid this when iterating on a Claude-powered app, the reading is handed to a separate subagent, a new one per round, which returns a proposed change and a short rationale. That single fresh subagent is the analyzer of eval hill-climbing, and it is spawned with the Claude Code Task tool.